**Q: I'm new to Zoom's OAuth permissions. If my app needs to change account settings, which scope is that, and what does it let the app touch?**

Among Zoom's classic OAuth scopes, look at `account:write:admin`, described as "View and manage account info". A scope is a named permission your app asks for, and the Zoom plugin's reference file in Anthropic's knowledge-work-plugins repository lists the APIs tied to each one.

For `account:write:admin`, those APIs let you get and update three kinds of settings: account settings, locked settings and an account's webinar registration settings. The list also has "Get indicators settings" (plus a version of that API marked deprecated), "Update the account owner", "Upload virtual background files" and "Delete virtual background files".